A landscaping crew scheduler asks `claude-opus-5-6` whether rain will delay tomorrow's job, and the reply stops with no forecast. The developer had assumed that, since the Claude API found the weather function on its servers, it would run the function there too.

Claude Platform's tool search tool handles discovery on the server side. The app's `get_weather` tool is deferred (`defer_loading: true`), so Claude searches the catalog, discovers it and calls it. The response then ends with `stop_reason: "tool_use"`, which signals that the call is waiting on the app.

From that point the flow is the same as for any normal tool call: the developer's code runs `get_weather` and returns a `tool_result`. The follow-up request again includes every tool definition in `tools`, deferred ones included. Tool search is available on Claude 4.5 and later models.